**October's miscellaneous bucket looks too small**

An accounting firm's fourth-quarter workbook groups Claude Enterprise spending by model and collects anything without a model under "Other". A Python step tests only for a null value. October's "Other" total seems light, and an unfamiliar entry sits in the list of models.

In Claude Enterprise Analytics API cost and usage reports grouped by `model`, rows that aren't attributed to a model, such as code execution and some flat fees, have `model: null`. Before November 1, 2026 (UTC), some of those rows have `model: "no-model"` instead. The two values should be handled identically, so the test needs to accept both:

```python
def model_label(row):
    if row["model"] in (None, "no-model"):
        return "Other"
    return row["model"]
```

With that change, October, November, and December share a single bucket. Such rows can also have `context_window: null`.